**Q: We've ended up with lots of per-directory CLAUDE.md files that say nearly the same thing. Does Claude Code offer a way to publish one set of conventions for everybody?**

It does: package the conventions as a plugin and put it in an internal marketplace. That plugin can replace many per-directory CLAUDE.md files with a single set of conventions that everyone installs.

You aren't forced into an all-or-nothing move. Claude Code's large-codebase settings are independent and layer on each other, so the plugin can carry the shared conventions while a directory with its own stack-specific rules keeps a committed CLAUDE.md maintained by its owner.